**Every outbound call from our sandboxes returns 503, whichever host we try. I figured the allowlist was wrong, so I've been editing it for an hour. Self-hosted Claude Managed Agents on Kubernetes, egress gateway on.**

Look at the cluster network instead. The gateway answers an unlisted host with `403`, whereas `503` on every request probably means that your network rewrites the pods' addresses. The `--masquerade-all` option of kube-proxy is one setting that does this.

Address rewriting breaks things because the egress gateway tells sandboxes apart by their pods' addresses. If a request arrives with a changed source address, that identification no longer works. Check how kube-proxy is configured, and check for anything else between the sandboxes and the gateway that alters pod addresses. Those addresses must reach the gateway unchanged.